One reporting integration is enough for a developer who supports both a Claude Console organization and a Claude Enterprise organization, because the two types share endpoints, parameters and response fields. When the report needs dollars, the code calls `GET /v1/organizations/analytics/cost`, which gives cost in USD. When it needs the number of tokens or requests, it calls `GET /v1/organizations/analytics/usage`. Those are the only two endpoints of the beta Usage and Cost Analytics API.